To see which apps a user has, check one, give it a new name or remove it, Claude can work with four app tools: `ample_app_list`, `ample_app_get`, `ample_app_rename` and `ample_app_delete`. The same tool list also contains `ample_deploy` and `ample_execution_get`. These tools ship with Ample Computer, the hosting plugin found in the Claude marketplace.